**What ties a signed transparency log checkpoint to one organization**

A verifier that stops once the signature checks out has finished only part of the work on a checkpoint from the beta Access Transparency transparency log in the Compliance API. It has shown, provided the key is among Anthropic's published key fingerprints, that the checkpoint came from Anthropic's transparency log service. To show that the checkpoint belongs to its own organization, the verifier derives `axt.anthropic.com/<organization UUID>` independently and compares it with the signed line that does the binding, the origin line.